A feature that still works after an organization brings its own key to Claude Platform isn't necessarily storing its data under that key. Several features stay available while their data is encrypted with Anthropic's key instead. This is a limit on the scope of customer-managed encryption keys (CMEK). **Settings** offers a way to switch off some of these features.